The `interleaved-thinking-2025-05-14` beta header is required on Messages API requests to Claude Haiku 4.5 and Claude Opus 4.5 when those models should think between tool calls. It turns on the interleaved thinking beta for them, but the header is only one of two conditions. Both models interleave only if the request also uses extended thinking, which is deprecated. No other models are listed as needing this header.